**`"titles"` vs `"updates"` for Claude's thinking display: same thing?**

*They both sound like progress indicators to me. Is one just the newer name?*

They are separate values of the thinking display setting, which controls the text inside `thinking_delta` events on a Messages API stream, and both are in beta.

`"titles"` streams short thinking titles that say what Claude is working on, with at most one title in each delta. `"updates"` streams only the progress updates written between tool calls, and just some models write those. Under `"updates"`, a thinking block that holds reasoning still sends at least one `thinking_delta` with an empty `thinking` string before its signature. Pick `"titles"` for brief labels of the current activity, and `"updates"` when the notes between tool calls are what you want to show.